**In or out: model and parameters in a cost or latency climb**

Model choice and API parameters such as `effort`, `max_tokens` and caching are usually the biggest levers on a Claude app's cost and latency. For that reason, a `/claude-api hillclimb` run (rounds of edits measured against a fixed eval) whose goal is lower cost or lower latency should record explicitly whether each one is in scope or out. Either answer is the user's to give, but it should not be left implied.